Adapting the test-case generator for his logistics team, Arjun needs to know which text lands in which slot of the instruction sent to Claude. In the Claude Cookbook notebook "Generate synthetic test data for your prompt template", the Python function `format_prompt_template_for_synth_evals` fills that instruction with chained string `.replace()` calls. `{{PROMPT_TEMPLATE}}` receives the user's template. `construct_variables_names` supplies the variable names joined by newlines, and `construct_variables_block` supplies the tagged output skeleton. Only the with-examples version has `{{EXAMPLES}}`, which gets each example dictionary formatted as XML by `construct_example_block`, joined by newlines.

```python
examples_block = "\n".join([construct_example_block(example) for example in examples])
return (
    synth_test_data_prompt_template_with_example.replace(
        "{{PROMPT_TEMPLATE}}", prompt_template
    )
    .replace("{{CONSTRUCT_VARIABLES_NAMES}}", construct_variables_names(prompt_template))
    .replace("{{CONSTRUCT_VARIABLES_BLOCK}}", construct_variables_block(prompt_template))
    .replace("{{EXAMPLES}}", examples_block)
)
```

The version without examples runs the first three replacements only.